**Checking token counts and speed tier in Managed Agents events**

To see whether a request in the Claude API's Managed Agents beta really ran at the `fast` or the `standard` inference tier, read `speed`, which mirrors `usage.speed` on `/v1/messages`. The field is optional and is absent unless the fast-mode beta is active. Alongside it are four token counts: `cache_read_input_tokens` and `cache_creation_input_tokens` for prompt cache reads and creation, plus `input_tokens` and `output_tokens`. The object holding these fields, used for `usage` on `span.outcome_evaluation_end` events, is `BetaManagedAgentsSpanModelUsage`.